At the end of each semester, a university library's subject-heading tool has to retire some sessions and reconfigure others. The developer wants one preparation routine that works for both jobs.

In Claude Managed Agents (beta), the shared step is closing the session's dynamic workflow runs, the batches that the agent starts for many-piece work. Do this before updating the session's `agent` with `sessions.update()`, and before an archive or delete.

There are two ways. Send a `user.message` asking the agent to stop its runs, since no event you send ends a run directly. Or wait for every run's `workflow_run.status_ended`. Waiting alone can hang, because a paused run might not end by itself. A session that is `idle` with `budget_reached` returns 400 to a `user.message` until the budget is raised or removed.

For an archive or delete, add one last step: send the request when the session is `idle`.